**`ServiceAccountWorkspaceMember` in an example response**

`ServiceAccountWorkspaceMember` is the object type of each entry in the `data` array returned by the Claude API's List Service Account Workspace Members endpoint. In an example 200 response, an entry has six fields: `created_by_actor_id`, `implicit`, `service_account_id`, `type`, `workspace_id` and `workspace_role`.

```json
{
  "created_by_actor_id": "created_by_actor_id",
  "implicit": true,
  "service_account_id": "service_account_id",
  "type": "service_account_workspace_member",
  "workspace_id": "workspace_id",
  "workspace_role": "workspace_admin"
}
```